**Q: Every time I hire, I sit through a kickoff meeting just so recruiting can write down what I want. Can Claude handle that part?**

Claude Cowork can. Anthropic's Claude Academy has an HR use case called "Open a new role," estimated at 10 minutes, built for this situation. Cowork runs the hiring-manager intake, meaning it interviews you about the role: what the person will own, which skills are must-have versus nice-to-have, the level and reporting line, and what good looks like at 90 days. It then writes a role spec in your standard format. The stated goal is a consistent role spec without the kickoff meeting. Anything you haven't decided yet goes on a separate list of open items for the recruiter.